**`This tool call was stopped before it finished. Its outcome is unknown.`**

This text closes the `content` of a `failed` result, the `tool_result` that ends an async tool call early on the Claude API. Two things come ahead of it. First is whatever identifies the work, such as the job ID. Second is any output that the application hasn't yet sent to Claude. For a test job that was stopped with one unsent line, the `content` could read:

```
Job 12: FAILED test_login
This tool call was stopped before it finished. Its outcome is unknown.
```